**Recipe: sort a finished Message Batch into answers, fixes and retries**

*Problem.* A batch sent to Claude's Message Batches API has ended, and some of its Messages API requests failed. You want the good answers stored by name and the errored requests separated by what they need next.

*Solution.* This code uses the Anthropic Python SDK on Python 3.10+, where `client` is an `anthropic.Anthropic()` instance and `message_batch` is the batch you created.

```python
batch = client.messages.batches.retrieve(message_batch.id)
print(batch.request_counts.succeeded, batch.request_counts.errored)

answers, to_fix, to_retry, other = {}, [], [], []

for result in client.messages.batches.results(message_batch.id):
    match result.result.type:
        case "succeeded":
            msg = result.result.message
            answers[result.custom_id] = next(
                (b.text for b in msg.content if b.type == "text"), ""
            )
        case "errored":
            api_error = result.result.error.error
            if api_error.type == "invalid_request_error":
                to_fix.append(result.custom_id)
            else:
                to_retry.append(result.custom_id)
        case "canceled" | "expired":
            other.append(result.custom_id)
```

*Discussion.* All four containers are keyed by `result.custom_id`, the label you gave each request at submission, so you can look up the original prompt for any entry.

`to_fix` collects validation errors, recognized by the type `"invalid_request_error"`. Correct those requests before retrying them. `to_retry` collects every other error type, which is treated as a server error and is safe to retry. The error object is reached through `result.result.error.error`, with `error` appearing twice.

The first two lines provide a cross-check. Once a batch has ended, `request_counts.succeeded` and `request_counts.errored` hold the totals, which you can compare with `len(answers)` and `len(to_fix) + len(to_retry)`. While a batch is still running, `request_counts.processing` is the figure to watch.

Python versions older than 3.10 have no `match/case`, so use an `if/elif` chain there.